**API key or OAuth session: which one Claude Code prefers**

When both an OAuth session and an API key are available to Claude Code, the key wins only under one condition: the user has approved it. That approval happens at a one-time prompt, shown the first time the key is used, in which Claude Code asks to trust it. Before the approval is given, the key exported as `ANTHROPIC_API_KEY` has no precedence over the OAuth session.